**`/setup-vertex`**

`/setup-vertex` is the Claude Code command that reopens the Google Vertex AI wizard, which configures Claude Code for Google Cloud's Agent Platform on the Google managed service. Run it after the first setup to change any of four things: your model pins, your Google Cloud project, your region, or your credentials. It brings back the same wizard that ran when you chose 3rd-party platform and Google Vertex AI at login.